# Decision guide: which Claude connector does an HR task need?

A connector links Claude to a tool your team already works in. With it, Claude can search and read the policies and templates stored there, and nobody has to upload each file. Choose by where the material lives.

| Where the material is, or what you need | Connector |
|---|---|
| The handbook, its addenda, and the onboarding template are in Drive | Google Drive |
| The policy library is in SharePoint or OneDrive | Microsoft 365 |
| A report needs headcount and people data | Gusto |
| The task involves employee records, time off, or reports | BambooHR |

Two conditions apply to any choice. Claude's access matches your own permissions in the tool. And depending on your permission setting, Claude requests your approval before it takes an action such as changing a record.

## When a connector is not the missing piece

Connectors supply access to information. Two other features cover different needs.

**You keep supplying the same files and rules.** Create a project, which stores reusable files and instructions and applies them to each chat opened inside it.

**You want ready-made instructions for common HR tasks.** Add the Human Resources plugin. It installs a group of skills together, a skill being a saved set of instructions for one task. The plugin covers recruiting, onboarding, performance reviews, compensation analysis, and policy guidance. After you add it, its skills are available in any chat. If your team handles a task in its own way, customize the plugin so that the skills follow that process.